A freelance translator keeps client glossaries, meeting summaries and to-do lists in the Notes app on her Mac. She works with Claude during the day and is tired of copying text back and forth whenever she wants a note read or changed.

The Claude marketplace on claude.com lists an extension for this, called Read and Write Apple Notes. Its short description is "Read, write, and manage notes in Apple Notes." The extension lets Claude interact with the user's macOS Notes app in four ways: creating notes, reading them, updating them and listing them. For the translator, that covers seeing which notes exist, opening a glossary, revising it and starting a new note for a new client. The listing page has an "Add to Claude" link, which opens in a new tab.